**Q: We shipped on a Claude model that's now a generation old. We need to cut spend, so upgrading is off the table and we should drop a tier, yes?**

Test the upgrade before you rule it out. If you're a generation behind on the Claude API, moving up to the newer model and lowering `effort` can be the cheapest change available. `effort` is the parameter that scales how many thinking and tool-use tokens the model spends on a problem.

The reason is that per-token price isn't per-task cost: a newer model that finishes in fewer turns can cost less end to end. This isn't guaranteed for every workload, so run your eval on the newer model at a reduced `effort` level, compare cost per task and pass rate, and only then consider a lower model tier.